`BetaManagedAgentsMultiagent20261001Params` exists under that name in both the Python and TypeScript Claude SDKs. It types the `multiagent_20261001` block, the `multiagent` configuration that turns on dynamic workflows for a Claude Managed Agents (beta) agent, shown here in TypeScript:

```typescript
multiagent: { type: "multiagent_20261001", workflows: { type: "enabled" } },
```

It ships in the SDK release that adds dynamic workflows, and that release also includes a type for every `workflow_run.*` event. Code should rely on these SDK-provided types.